A delivery startup's in-house attorney is considering a contractor arrangement for a route planner. She worries that a tidy checklist could make a disputed legal point look resolved.

Anthropic's claude-for-legal repository addresses this in the worker-classification skill of its employment-legal plugin. A prong is one element of a classification test, and the skill notes that some prongs of some tests are heavily contested in case law and sensitive to the facts. It tells Claude to identify those contested prongs explicitly and not to paper over them. The reasoning is that stating a test does not mean its application to a particular set of facts is settled.

When she runs `/employment-legal:worker-classification`, the skill directs Claude to flag two kinds of prong: those that require attorney judgment and those that have generated recent litigation in the jurisdiction.